`installation_source` is a field of the `BetaConnector` object, which the Claude API's Connectors API uses for a remote MCP server that an organization has added. Its value is `directory` exactly when the `directory_connector` field is set. Another value it takes is `custom`. The Connectors API, which returns the object from Get Connector, is in beta and available only to Claude Enterprise organizations; Claude Platform (Claude Console) organizations and organizations with HIPAA readiness enabled cannot call it.